**Q: I was chatting with Claude Pro about some files in my Google Drive, got a great answer, and hit thumbs up without thinking. Did I just send my Drive files along with the feedback?**

The raw Drive content isn't part of it. Feedback data sent through Claude's thumbs up/down button on the consumer plans (Free, Pro and Max) does not include raw content from connectors such as Google Drive, and the same goes for remote and local MCP servers. However, feedback does store the entire related conversation, so connector data may be included if it was directly copied into your conversation with Claude. Text that you pasted from those files into the chat could therefore be in the stored feedback.